A Team or Enterprise member may find MCP skills off in Claude Code while a Pro, Max, or Ultra subscriber has them on. Team and Enterprise organizations have to enable the feature themselves until January 21, 2027, the date it becomes on by default for those plans. Organizations with a compliance setting, for example HIPAA, zero data retention, or customer-managed encryption keys, keep an off default after that date. These plan rules describe people who sign in with `/login`.